**Knowing when a Claude Desktop session is done**

You can switch away from a session in the Code tab of Claude Desktop and still learn when its task completes. For a session belonging to a project, the project's notifications are what reach you. For other sessions, as long as you aren't looking at the session when it finishes, the desktop app alerts you with an OS notification.